**Q: How do I choose whether gateway sign-in in Claude Desktop on 3P opens a browser or uses the Microsoft broker?**

The key `inferenceGatewayOidcAuthFlow` (Gateway sign-in flow, since version 1.25927.0) sets how the identity provider (IdP) sign-in for the gateway runs. It accepts `browser`, which uses the system browser and is the default, or `broker`, which uses the OS Microsoft Entra broker.

This key is deprecated. The replacement is `inferenceIdpAuthFlow` together with `inferenceIdpOidc`, and you should move to them once every desktop in your fleet is on a release that reads them. The original key keeps working, and no end date has been set.